**The EFS eligibility check on Amazon Bedrock**

The eligibility check decides whether an end customer qualifies for Enterprise Frontier Safeguards (EFS), and a platform on Amazon Bedrock performs it exactly as it would on Claude Platform. It has three parts: get the ID of Anthropic's newest eligibility list, download the list to the platform's own systems, and look for the end customer in it. The first part is a call in the beta namespace of the Anthropic Python SDK:

```python
import anthropic

client = anthropic.Anthropic()

page = client.beta.user_profiles.eligibility_lists.list(
    policy="efs_edc_20261119",
    limit=1,
)
```